**Decision guide: delete a memory or redact a version?**

Claude Managed Agents memory stores (public beta) keep two kinds of object that can hold text. A *memory* (`mem_...`) is the live file that agents read. A *memory version* (`memver_...`) is a historical snapshot written on every change. Each has its own removal call, shown here in the Python SDK.

**Delete the memory when the live file should go away.** The call takes the memory's ID:

```python
client.beta.memory_stores.memories.delete(mem.id, memory_store_id=store.id)
```

When the removal should depend on the file still having a known content hash, add `expected_content_sha256` to turn it into a conditional delete.

**Redact a version when text must be scrubbed from history.** The intended uses are leaked secrets, PII and user-deletion requests. The call takes a version ID:

```python
client.beta.memory_stores.memory_versions.redact(version_id, memory_store_id=store.id)
```

Over raw HTTP the equivalent is `POST /v1/memory_stores/{memory_store_id}/memory_versions/{version_id}/redact`.

Redaction removes exactly four fields: `content`, `content_sha256`, `content_size_bytes` and `path`. The rest of the version is kept, so the audit trail of who acted and when remains readable.

**Do both when a secret was written to the store.** Credentials, API keys and tokens should never be placed in memory, because memories are returned verbatim into later sessions that mount the store. If one has been written anyway, delete the memory and redact the affected versions.

| Goal | Call | Addressed by |
| --- | --- | --- |
| Remove the live file | `memories.delete` | `mem_...` ID |
| Remove it only at a known hash | `memories.delete` with `expected_content_sha256` | `mem_...` ID |
| Scrub a past snapshot | `memory_versions.redact` | `memver_...` ID |